Walk cost is the cost read for each cell (one model at one effort level) while a Claude model × effort search is under way, and it is a cache-cold figure. Cells cannot be relied on to reuse one another's prompt cache, so the readings lack the savings that caching brings. Production cost will be lower than walk cost by the cache rate. Two treatments are acceptable: warm the cache for each cell, or annotate the readings to show that they were taken cold.